**The three components of a Claude skill**

A Claude skill, defined in a SKILL.md file, needs three core components. The name is a clear identifier, the description says when to activate the skill, and the instructions say how to execute it. Anthropic's guide to creating Skills notes that only the name and the description influence triggering, which is Claude's ability to call a skill for specialized knowledge or workflows.